Waiting longer than 5 minutes to retry a refused Claude request on another model means paying the cache write price instead of the cache read price for the cached conversation. An application that queues refused requests for a later pass should account for this deadline. The cause is expiry of the token issued by fallback credit, a beta feature of Claude Platform, which is valid only for those 5 minutes.